**Review notes: permission behavior in Claude Code after the August 25, 2026 releases**

A teammate asked for a review of the permission setup on their Mac. The comments below refer to Claude Code 2.1.243 and 2.1.246, both released on August 25, 2026.

**Comment 1: the Git allow rule.** The setup contains this Bash allow rule:

```
Bash(git * main)
```

The wildcard sits before the Git subcommand. A rule written this way also matches options inserted ahead of the subcommand, so it allows more than it appears to. Version 2.1.246 added a warning at startup for Bash allow rules with this pattern, and this rule is the kind it flags. Please check whether the wildcard needs to be in that position.

**Comment 2: auto mode rules.** You asked where to see the classifier rules for auto mode. Version 2.1.246 gave `/permissions` an Auto mode tab, where those rules can be both viewed and edited.

**Comment 3: network hosts in the sandbox.** Before 2.1.243, the prompt for the sandboxed Bash tool listed the allowed network hosts, and Claude could assume that any unlisted host was blocked. That release removed the list from the prompt so that Claude attempts the request and you can approve a new host. Expect to be the one who decides on unfamiliar hosts.

**Comment 4: Finder access.** Computer use on macOS also changed in 2.1.243. Clicking the desktop, the Dock or a Finder window began to require granting Finder through the access dialog, the same as for any other app. If your task involves any of those three targets, grant Finder when the dialog asks.